`workspace_id:` is a constructor argument accepted by two beta clients in the Anthropic Ruby SDK: `Anthropic::AWSClient` (Claude Platform on AWS) and `Anthropic::GoogleCloudClient` (Claude Models on Google Cloud, Anthropic managed). Both classes ship in the main `anthropic` gem; the first also requires `aws-sdk-core` and the second `googleauth`.

```ruby
aws = Anthropic::AWSClient.new(workspace_id: "your-workspace-id")
google = Anthropic::GoogleCloudClient.new(workspace_id: "your-workspace-id")
```

Each has an environment variable as an alternative: `ANTHROPIC_AWS_WORKSPACE_ID` for the AWS client and `ANTHROPIC_GOOGLE_CLOUD_WORKSPACE_ID` for the Google Cloud client.